Windsor.ai for Paid Media, a Claude marketplace plugin from Windsor.ai, can create different objects depending on the ad platform, according to its listing. On Google Ads it creates Search, Display and Performance Max campaigns. On Meta Ads it creates campaigns, ad sets, ads and lead forms. For both TikTok Ads and ChatGPT Ads it creates campaigns, ad groups and ads. On Microsoft Ads it creates ad groups, keywords and responsive search ads.